**How do I undo the automatic copy of my old sessions in Claude Desktop on 3P? Will it just copy them back?**

Open **Settings > Import & export** in Claude Desktop on third-party (3P) and find the copy under **Import history**. Click **Remove**. That deletes the sessions copied from your earlier third-party configuration, together with the projects that were copied with them. The app won't copy them again afterward.

Version 20.24353.0 or later adds two behaviors. A deleted project's memory notes are deleted along with it. A project in which you started a chat, a task, or a Code session is kept. Copied scheduled tasks, live artifacts, designs, and slide decks aren't deleted by **Remove**.